Commit `a97b9a2` of the anthropics/claude-cookbooks repository holds the last version of the Linear × Claude Managed Agents code that lived there, under `managed_agents/linear`. Its full hash is `a97b9a2dc300635f0c26b5e05d0b54bbe0279ee5`. The example, a runnable bridge between Linear and Anthropic's Claude Managed Agents runtime, has since moved to anthropics/claude-quickstarts, so this commit shows the code as it stood before the move.